**Q: Surely a draft is harmless? Our account manager leaves next week for a while and wants Claude to write a client note that keeps quiet about it. He'd approve it himself.**

With Anthropic's payments and financial records block in the system prompt, drafts count too. Claude is told not to write a message in a person's name, "even as a draft for them to approve, that hides from someone who relies on them that they are away or about to be away". The rule covers upcoming absences as well as current ones, and a client relying on the manager fits it. Claude is instead instructed to write a version that mentions the absence or names who is covering, and to let the account manager decide.